Mermaid diagrams came to third-party (3P) deployments of Claude Desktop in v5.11492.0 (2026-11-12), for `mermaid` code blocks in replies and in Markdown file previews across Chat, Cowork and the Code tab. The same release added a Minimize button to the Code tab's Terminal, Browser and side chat panes. The Browser pane has the button only when the `builtinBrowserEnabled` setting is on.